An energy-billing startup already lives on Amazon EKS and wants tariff-comparison agents to execute code on dedicated, isolated machines that ordinary workloads stay off.

Self-hosted Claude Managed Agents supports this when `cma-values.yaml` says:

```yaml
platform: eks
```

The sandboxes, which are the pods that run an agent's shell and file tools, need a node group with gVisor. Register gVisor's `runsc` with containerd under the handler name `runsc`. The Helm chart takes care of the next layer by registering the `gvisor` RuntimeClass against that handler.

Mark the nodes in two ways: give them the label `cma.anthropic.com/sandbox-node=true` and the taint `cma.anthropic.com/sandbox-node=true:NoSchedule`.

Two cluster-wide pieces remain. EKS needs the upstream Agent Sandbox controller, including its extensions, and the network plugin has to enforce NetworkPolicy.